**Q: I added a `fallbackModel` chain in a second file under `managed-settings.d/`, expecting Claude Code to append it. The original chain vanished. Bug?**

That is intended. When two managed settings files, meaning `managed-settings.json` or files in `managed-settings.d/`, set the same key, lists normally combine and nested blocks merge key by key. Four keys behave differently:

- `fallbackModel`: the later file's chain replaces the earlier chain entirely.
- `modelPicker`: the later lineup replaces the earlier lineup entirely.
- `extraKnownMarketplaces` and `managedMcpServers`: an entry in a later file replaces an earlier entry of the same name in full.

"Later" follows merge order: `managed-settings.json` first, then the directory's `*.json` files alphabetically. To keep the models from your original chain, write the complete chain in the last file that sets `fallbackModel`.